**Do I have to run the searches myself when using Claude's web search tool?**

*I expected to write a loop: Claude asks for a query, I call a search engine, I send results back. Is that how it goes?*

Not with this tool. Once web search is included in your Claude API request, the work splits like this. Claude, for example `claude-opus-5-6`, reads the prompt and judges whether and when a search is needed. The API then executes the search and hands the results to Claude. That search-and-read cycle may happen several times inside one request. When its turn finishes, Claude returns a final answer that cites its sources. Your code supplies the tool definition and the prompt, and it needs no search engine integration of its own.